**`response.content` with thinking enabled**

`response.content` holds the content blocks of a Claude reply in the Anthropic Python SDK, and each block has a `type`. With thinking enabled, loop over it and branch on `block.type`. A `thinking` block offers `block.thinking` and `block.signature`, a `redacted_thinking` block offers `block.data`, and a `text` block offers `block.text`.

```python
for block in response.content:
    if block.type == "thinking":
        print(block.thinking, block.signature)
    elif block.type == "redacted_thinking":
        print(len(block.data))
    elif block.type == "text":
        print(block.text)
```

On Claude Sonnet 5.5, `block.thinking` is empty unless the request set `"display": "summarized"`.